**Why a new branch appears after commenting on a closed PR**

Pushing to the branch of a closed pull request is not possible for Claude, so a request made on a closed or merged PR results in a fresh branch. Requests made on an issue also produce a new branch every time, and that branch comes with a timestamp. Only an open PR keeps the work on its existing branch, which receives the push directly. These context-dependent rules belong to Claude Code Action, the GitHub action `anthropics/claude-code-action`.